**Design note: adding prompts to a data analysis MCP server in Python**

**Context.** Our Model Context Protocol (MCP) server concentrates on data analysis, and its users currently write their own instructions for Claude each time. MCP lets a server define prompts, which are pre-written templates that clients can use instead.

**Decision.** We will define prompts on the server.

**Reasons.** Servers with a specific focus area, such as data analysis, document management or code generation, are where prompts are particularly valuable, since well-tested prompts can make effective use of the server's tools. We can spend the effort of crafting and testing each prompt and then offer it to anyone who uses the server. Our users benefit without needing expertise in prompt engineering.

Two further gains matter to us. The first is quality control: we can refine a prompt before users see it. The second is consistency: all users work from one high-quality prompt, where today each improvises a different one.

**Implementation.** In Python, prompts follow a decorator pattern much like that of tools and resources. The decorator `@mcp.prompt(name=..., description=...)` sits above the function that builds the prompt, where `mcp` is the server object.

That function returns `list[base.Message]`, a list of messages that can go directly to Claude. A simple prompt needs only one user message in the list. Where an analysis task calls for something more complex, the same return type can hold multiple user and assistant messages.